**Why would Claude's batch API refuse `speed` and `fallbacks`? Both work on my regular calls.**

Neither feature applies to batch processing, so the Message Batches API returns a validation error for a request containing either one.

The `speed` parameter controls Fast mode, which tunes synchronous latency. A batch is processed asynchronously, so synchronous latency has no bearing on it. The `fallbacks` parameter configures server-side fallback, and server-side fallback doesn't apply to batches either. If some batched requests are refused, you retry those requests instead of relying on `fallbacks`.

Strip both parameters from each request before it goes into a batch.